An approver for the beta browser toolset (`browser_toolset_20260801`) in the Anthropic TypeScript SDK can be looking at an outdated address. The URL handed to `confirm` was taken from the most recent driver report, so the tab might already be elsewhere, and the call executes on whatever page it has reached. Sometimes no address exists to show: on the very first call, or when the targeted tab is absent from the report. Read `undefined` in those cases as an unidentified page rather than a blank tab. The field in question is `ctx.tabURL`.